# Step by step through "Cyber at the Frontier, Level 1"

Anthropic lists five parts for its cyber defense workshop "Cyber at the Frontier, Level 1: Defend at the Speed of AI". They are given here in the listed order, with what a participant does in each.

**Step 1: See what changed.** The opening part looks at how attackers use AI agents today and why the patch window, meaning the time from a public patch to a working attack, is now hours. It also covers what AI can and can't do for defenders.

**Step 2: Know what you have.** Working with Claude, the participant builds a systems inventory. For each system, the inventory records what it runs and who owns it.

**Step 3: Threat model first.** Claude interviews the participant and drafts a short threat model. The purpose of that document is to tell the participant which security findings matter.

**Step 4: Find and fix.** One flaw is taken from scan to draft fix with the Claude Security plugin. This happens in a guided browser simulation, in which the participant walks through the plugin, reads its checked findings and reviews a draft fix that a person approves.

**Step 5: Plan your first hour.** The last part turns to incident response. The participant builds a plan for the first hour of an incident, with clear owners, and leaves the workshop with it.